**If Vital Care Finder shows a doctor as matching my plan, can I treat the visit as covered and have the plugin schedule it?**

No on both counts. Vital Care Finder, the Claude marketplace plugin for finding and comparing US doctors, does not book appointments and does not guarantee insurance coverage. Its listing states the limit in these words: "Vital Care Finder does not book appointments or guarantee insurance coverage. Confirm availability, network status, and benefits with the provider and insurer." An insurance match is one of the factors that the plugin offers for comparing providers. You still need to check those three items yourself and arrange the appointment outside the plugin.